**Where in the Kubernetes server chart for self-hosted Claude Managed Agents do I put `GOOGLE_APPLICATION_CREDENTIALS` or `AZURE_CLIENT_SECRET`?**

You don't put them there. The server chart passes no AWS, Google Cloud, or Azure variables, so on Kubernetes a credential for those clouds arrives through your cloud's workload identity.

Start by creating a service account that carries your cloud's workload identity annotation. The chart's `values.yaml` tells you which annotation that is. Next, set `server.serviceAccountName` to the name of the service account you created.

Azure Kubernetes Service has one additional requirement: `server.azureWorkloadIdentity` must be set to `true`. Once the credential is arranged and the provider's `inference:` block is in the settings file, restart your servers and check the provider.